To check whether Anthropic's product-legal plugin judges risk as the user does, give it a question whose answer is already settled. The plugin's cold-start-interview skill recommends this as a first run: take one question from a product manager (PM) that the user previously answered and see if the plugin's response matches the user's calibration. The command for this test is the triage skill `/is-this-a-problem`.